**`claude auth login --sso` after an Entra ID email fix**

`claude auth login --sso` is the Claude Code command to re-run once a Microsoft Entra ID SSO/SCIM email mismatch has been fixed, if that mismatch had broken Claude Code authentication:

```
claude auth login --sso
```

For a Console organization, the command takes an additional flag:

```
claude auth login --console --sso
```

In either case, the person confirms that the email matches their provisioned seat. The scenario applies to Enterprise plans and Console organizations using SCIM provisioning.